Does the next page hold older or newer records? In Anthropic's Compliance API the answer varies. Lists of activities and of local and remote sessions begin with the newest items. Lists of chats and chat messages begin with the oldest, and session messages do so by default. Organization, project, user, role, and group lists follow orders specific to each endpoint. The `after_id` cursor only moves forward in result order, so time direction comes from the endpoint's sort order.